**Minimize and Expand**

**Minimize** is a button in a pane's header in the Code tab of Claude Desktop. It keeps the Terminal, Browser, iOS Simulator, or a side chat in view at a small size. **Expand**, in the minimized pane's header, restores the full pane, and the close button beside **Expand** closes it. **Minimize** requires Claude Desktop v4.0.0 or later, or v5.11492.0 or later with a third-party provider. In a cloud session, the Browser pane has no **Minimize** button.